After a drone-inspection company deploys the link between Claude and its flight-log MCP server, an engineer lists the Jobs in the namespace to confirm that setup ran. No setup Job is there, and she wonders whether it was skipped.

A missing Job after a successful install is the expected result. Her cluster uses MCP tunnels on Claude Platform (research preview) with programmatic access, installed like this:

```bash
helm install mcp-tunnel \
  oci://us-docker.pkg.dev/anthropic-public-registry/charts/mcp-tunnel \
  --version 2.1.0 \
  --namespace mcp-tunnel --create-namespace \
  -f values.yaml
```

In this mode the chart's setup component, which fetches the tunnel token and registers a CA with Anthropic, runs as a Helm pre-install hook Job. `helm install` blocks until that Job completes, and on success Helm deletes the Job automatically. The same command also installs the chart without programmatic access, but there the setup component does not run at all.